# Decision guide: choosing feature headers in the Zoom Video SDK for Windows

This guide matches features of the Zoom Video SDK for Windows to their C++ headers, using the list in the Windows API reference of the partner-built Zoom plugin (anthropics/knowledge-work-plugins). A helper is an SDK object for one feature, such as chat or cloud recording.

**If the feature has a standard helper header,** build the path as `helpers/zoom_video_sdk_<name>_helper_interface.h`. Ten names fit: user, audio, video, share, chat, recording, livestream, livetranscription, phone and video_source.

**If the app records,** include `helpers/zoom_video_sdk_recording_helper_interface.h`. The SDK's `RecordingStatus` enum has five values to account for: `Recording_Start`, `Recording_Stop`, `Recording_Pause`, `Recording_Connecting` and `Recording_DiskFull`.

**If the app uses live transcription,** include `helpers/zoom_video_sdk_livetranscription_helper_interface.h`. The enum `ZoomVideoSDKLiveTranscriptionStatus` has only two values, `ZoomVideoSDKLiveTranscription_Status_Stop` and `ZoomVideoSDKLiveTranscription_Status_Start`.

**If the app uses the command channel (custom signaling) or sends raw audio,** keep the `helpers/` folder and drop `_helper` from the file name:

```cpp
#include "helpers/zoom_video_sdk_cmd_channel_interface.h"
#include "helpers/zoom_video_sdk_audio_send_rawdata_interface.h"
```

**If the app needs the message interfaces,** leave the folder out. The two headers in this group cover chat messages and session info:

```cpp
#include "zoom_video_sdk_chat_message_interface.h"
#include "zoom_video_sdk_session_info_interface.h"
```

Chat appears in two groups as a result. Its helper header is `helpers/zoom_video_sdk_chat_helper_interface.h`, while its message header, `zoom_video_sdk_chat_message_interface.h`, is included without the `helpers/` prefix.